**How can I confirm that the local Microsoft 365 connector in Claude Desktop on 3P dropped from broker to browser sign-in? One user says they may have closed the account dialog.**

Search the connector's log file for a `local_auth_broker_fallback` event. The connector records that event when it falls back from sign-in through the OS identity broker to sign-in through the system browser. With `microsoftAuthBroker` at its default of `auto`, this happens after a brokered attempt fails with an error that the broker cannot recover from.

Your user's action isn't the cause, because canceling the broker dialog doesn't trigger the fallback. If the event is in the log, fix the broker requirement that caused it and restart Claude Desktop.